**Legacy ZDR and workspace-based traffic separation**

Legacy ZDR is a conditional prerequisite for the Claude Platform check that determines which of your customers ("end customers") can be offered zero data retention (ZDR) on certain models. You need it if you separate eligible traffic from other traffic by workspace. A company that doesn't have Legacy ZDR, or isn't sure whether it does, should read the guidance titled "If you don't have Legacy ZDR" before it begins.